A student writing tests for a toy shop forces an operation to fail halfway and needs to know what state the data should be left in. In tinyshop, the sample in Anthropic's claude-cookbooks repository, rule 15 of `RULES.md` answers for work done inside `Store.transaction()`: it is all or nothing. When it fails, every table is as it was before. The metrics counters are the one exception, so her test should compare all tables before and after the failure and leave the counters out of that comparison.

The other stock rules suggest further tests. Rule 14 says that stock never goes below zero and that cancelling an order gives back what it had reserved. Rule 16 says that saving the store and loading it gives the same shop, and adds: "Whatever worked before works after."